Cyera's listing on the Claude Marketplace includes the capability "Stop Agents from Executing Destructive Actions." It names three kinds of action that Cyera intercepts: out-of-policy commands, unapproved database modifications and unauthorized external transfers. The interception happens at execution, and the listing says this catches the actions before they can cause harm.